SEP-1046, the Model Context Protocol (MCP) proposal created on 2025-07-23, explained its motivation through the history of the MCP authorization specification. The original version of that specification mentioned the OAuth client credentials flow, but subsequent revisions dropped it. As a result, when SEP-1046 was written, the specification said nothing about how to handle machine-to-machine scenarios in which an end user is unavailable for interactive authorization. That gap describes the situation at that date; the current MCP specification and its changelog hold today's requirements.